People at Anthropic can look at the findings of automated safety monitoring when two conditions hold together: the Claude workspace uses Anthropic-managed storage, and its human review setting is turned on. The reviewers are a small, specialized team, and the setting that governs them is named Anthropic Human Review. A workspace on the beta Enterprise Frontier Safeguards program does not meet those conditions, because that program keeps the review off.